`672h` is the threshold for `risk_detection.retention_age`, the setting that says how long self-hosted Claude Managed Agents keeps risk detection reviews and past checks. What a shorter value does depends on `risk_detection.serve`, the setting for whether the server offers risk detection. When `serve` isn't set and the server offers the feature, the server uses `672h` instead of the shorter value, and it still deletes data. When you have set `serve: true` yourself, a value under `672h` prevents the server from starting.